"It's rejecting the model by name," Aisha told her teammate. She writes internal tooling for a hospital supply company and had just switched Claude Code to Amazon Bedrock's Mantle endpoint. The response was a `400` error that quoted the model ID she had configured, and she wondered whether she had mistyped something in her AWS permissions.

On Mantle, a `400` naming the model ID has a specific meaning: Mantle doesn't serve that model. Mantle keeps its own lineup, distinct from the standard Amazon Bedrock catalog.

Her next step depends on how she connects. With a direct connection, she picks a Mantle-format ID that Mantle serves, or runs Mantle alongside the Invoke API, which then receives IDs in other formats. Through a gateway, she asks its operator which IDs to use.